**We're moving our fast mode traffic from Claude Opus 5 to Claude Opus 5.5. Does `fast-mode-2026-02-01` have to come along?**

It doesn't. That beta header is required for fast mode in one case: Messages API requests to Claude Opus 5. Claude Opus 5.5 is not listed as needing it, and the same goes for Claude Fable 5.2, Claude Mythos 5.2 and Claude Opus 5.6.

On the Claude API, setting `speed` is enough to run Claude Opus 5.5 in fast mode, the premium-priced faster inference configuration. In the Python SDK:

```python
client = anthropic.Anthropic()

response = client.messages.create(
    model="claude-opus-5-5",
    max_tokens=1024,
    speed="fast",
    messages=[{"role": "user", "content": "Write a unit test for a date parser"}],
)

print(response.usage.speed)  # "fast" or "standard"
```

Keep the header on any fast Messages API requests that still go to Claude Opus 5.